After adding Claude's streamed status lines to a customer-support widget, a developer deleted the old spinner. Testers now report that on some questions the widget shows nothing at all before the reply appears.

The status lines are thinking titles, a beta Messages API feature that reports what Claude is working on. A streamed request gets them by setting `thinking.display` to `"titles"` and sending the `thinking-display-titles-2026-12-01` header. No fixed count of titles is promised. One thinking block can have several, and another can have none.

The spinner should come back. The widget shows its own indicator from the start of the request and keeps it up until a title arrives. From then on, it displays the latest title. When a block has no titles, users still see the app's indicator.